The `/login` screen in Claude Code was reworked in version 2.1.326. Its code now goes in a proper text field, a rejected code says why underneath, and pasting in a short window scrolls the field into view. Sign-in prompts also handle a wrong paste better: pasting a verification code or a web address produces a message saying what to do instead, and the prompt stays so the right code can be pasted (anthropics/claude-code#97).